`display_name` is a read-only String attribute of the `anthropic_skill` data source in the public beta Anthropic Terraform provider. It is a human-readable, single-line label for the Skill, with a maximum of 255 characters. The attribute is always set: when it is omitted at creation, it is derived from the `name` in the SKILL.md frontmatter. Display names are not unique.

```hcl
output "display_name" {
  value = data.anthropic_skill.example.display_name
}
```